# Decision Guide: Service Accounts and Workspaces in the Claude API

The Claude API lets an organization manage service accounts and workspaces together from two sides. Some endpoints begin with the service account, and others begin with the workspace and treat the account as a "service account workspace member".

**Which workspaces does a given service account have?** Start from the account with `GET /v1/organizations/service_accounts/{service_account_id}/workspaces`.

**Which service accounts are members of a given workspace?** Start from the workspace with `GET /v1/organizations/workspaces/{workspace_id}/service_accounts`.

**Adding from the account's side?** Send `POST /v1/organizations/service_accounts/{service_account_id}/workspaces`, which is Add Workspace To Service Account.

**Adding from the workspace's side?** Send `POST /v1/organizations/workspaces/{workspace_id}/service_accounts`, which is Create Service Account Workspace Member.

**Looking at or changing one service account workspace member?** Both IDs go in the path. `GET` retrieves the member and `POST` updates it:

```
GET  /v1/organizations/workspaces/{workspace_id}/service_accounts/{service_account_id}
POST /v1/organizations/workspaces/{workspace_id}/service_accounts/{service_account_id}
```

**Removing a workspace from a service account?** The account-side request is Remove Workspace From Service Account:

```
DELETE /v1/organizations/service_accounts/{service_account_id}/workspaces/{workspace_id}
```

**Which credential goes with the request?** The choice of side makes no difference. Service account endpoints do not accept Admin API keys, and each of them requires an OAuth access token that carries the `org:admin` scope. There are two ways to obtain that token: run `ant auth login --scope org:admin`, or use a workload identity federation rule.